**Tools reverted after compaction, with no rejection**

A `claude-haiku-5-5` conversation changed its available tools through a `role: "system"` message, got compacted with the beta header `compact-2026-09-04`, and the change is now gone even though the Claude API took the block. This is what happens when the block has no record of the change, and the fix is to state it again. To have it carried next time, put `inline-tools-2026-09-15` on the compaction request and on every request containing the block, and don't modify the block. The record that the API reapplies on each such request is the `tool_changes` field.